AGENTS.md for the "Ship Your First Managed Agent" workshop (anthropics/cwc-workshops) gives the coding agent two safety rules. First, it must never print, log or paste the API key, and never put the key in a prompt, an event or a resource. Second, it must not delete or archive anything through the API itself. Removal is left to a fixed script, which the file says does that job safely:

```
python cleanup.py
```